Taking a Zoom Room out of a Zoom Phone account is done with a DELETE request, operation ID `RemoveZoomRoom`. Fetching a room that is under a Zoom Phone license uses GET (`getZoomRoom`), and changing that room uses PATCH (`updateZoomRoom`). According to the Zoom Phone API inventory in the Zoom plugin for Claude, hosted in anthropics/knowledge-work-plugins, each of these requests names the room by its ID on one common path:

```
https://api.zoom.us/v2/phone/rooms/{roomId}
```